**Q: New to Claude Code agent files. If I write a `tools` list, do I need to include `Agent`? What if I leave it off?**

The Agent tool is what an agent uses to spawn subagents, so including it or not decides whether delegation is possible. Listing plain `Agent`, with no parentheses after it, lets the agent spawn any subagent with no restriction on type:

```yaml
tools: Agent, Read, Bash
```

Leave `Agent` out of the `tools` list and the agent loses that ability: it can't use the Agent tool to start Claude Code's built-in subagents or any custom subagents you've defined. Parentheses, as in `Agent(worker, researcher)`, are for naming specific types, and that list applies only when the agent runs as the main thread with `claude --agent`.